Kenji owns the Claude organization for one subsidiary of a manufacturing group. Outside partners with other companies' email addresses are in his Slack workspace, and he has been checking by hand that none of them links a Claude account.

Claude Tag, the Claude app in Slack, has a toggle for this on Enterprise plans when the organization belongs to a parent enterprise organization. As an Owner, Kenji opens the **Slack** page's **Advanced** tab and turns on **Restrict to your verified domains** in the **Access** group. A Slack user whose profile email isn't on one of the enterprise's verified domains then has the sign-in refused. Every organization under the enterprise shares those domains.

The effect reaches past his subsidiary: turning it on in any one organization also stops Slack users on a verified domain from linking a Claude account to any organization outside the enterprise.